According to the "Absent is not zero" file in Anthropic's Small Business plugin, "a date later than today is corrupt." Recency scoring, which ranks records by how recently they were active, reads a future date as maximally recent, so bad records float to the top. The file tells the plugin's skills to compare every date against today before scoring it and to treat anything in the future as empty.